A coverage figure of 27,000+ active and delisted U.S. tickers appears on one plugin listing in the Claude marketplace. Tickers are the trading symbols that identify securities, and the count includes symbols still trading as well as those that have been removed from an exchange. The listing describes the data as structured and real-time, and says it is made available to Claude through the plugin named Financial Datasets.